**Design note: tool concurrency for a documentation-audit agent (Claude Agent SDK, Python)**

*Goal.* The agent compares a project's documentation with its code and corrects outdated pages.

*Built-in tools used.* `Glob` locates documentation files by pattern, `Grep` searches their content with regex, and `Read` opens them. `WebFetch` fetches and parses linked pages, and `WebSearch` searches the web for a replacement when a link is gone. `Edit` modifies existing pages, `Write` creates new ones, and `Bash` handles scripts and git operations.

*Extensions.* The SDK offers three routes beyond the built-in tools, and this design uses each one. An MCP server connects the agent to the product database, MCP servers being the way to reach external services such as databases, browsers, and APIs. A custom tool handler defines a glossary lookup. The team's review workflow is a project skill, loaded through setting sources.

*Concurrency.* A turn is one pass through the agent loop, and Claude may request several tool calls in one turn. How they are scheduled depends on the tool, in both the Python and TypeScript SDKs:

| Tool | Scheduling |
| :- | :- |
| `Read`, `Glob`, `Grep` | Can run concurrently |
| MCP tools marked as read-only | Can run concurrently |
| `Edit`, `Write`, `Bash` | Sequential, to avoid conflicts |
| Custom tools | Sequential by default |

*Decision.* The glossary lookup changes nothing, so its annotations will set `readOnlyHint`, which enables parallel execution for a custom tool. The field name comes from the MCP SDK and is spelled `readOnlyHint` in Python as well as in TypeScript.